`disableArtifact` is a deprecated Claude Code setting. Its replacement for turning the Artifact tool off is `enableArtifact`. Both keys are scoped to any settings file, meaning user, project, local or managed. With `enableArtifact`, a `false` in any of those files turns the Artifact tool off, and no file can turn it back on. A configuration that still relies on `disableArtifact` should move to the replacement key.